# Decision guide: MCP connector or your own MCP client?

Claude Platform gives you two routes to tools on a Model Context Protocol (MCP) server. The MCP connector, in beta, takes an `mcp_servers` parameter and connects for you. The alternative is a client that you run, paired with the Anthropic SDK's client-side MCP helpers.

**What does the server look like?** A remote server reachable by URL, from which you need only tools, suits `mcp_servers`. Local servers, MCP prompts, MCP resources or a need for more control over the connection call for the helpers.

**Will the work run in batches?** That's no reason to avoid the connector. Message Batches API requests accept `mcp_servers`, and an MCP tool call made through a batch is priced the same as one made in a regular Messages API request.

**How is connector data retained?** ZDR (zero data retention) arrangements don't cover the MCP connector. Anthropic's standard data retention policy governs the data exchanged with MCP servers, and that includes both tool definitions and execution results.

**Has an admin disabled the connector?** If **Allow access to the MCP connector** is off for your organization, `mcp_servers` is unavailable. Clients that you run yourself fall outside that setting, so the helpers let you keep using MCP tools.

**Is existing connector code on the old version?** The `mcp-client-2025-04-04` beta header is deprecated, but leaving it doesn't mean leaving the connector. Switch the header to `mcp-client-2025-11-20`, and move tool configuration from the server definition into MCPToolset objects (entries of type `mcp_toolset`) in the `tools` array. That pattern lets you allowlist tools, denylist tools, or configure each one individually.